No separate state file tracks the current matter in the litigation-legal plugin from Anthropic's claude-for-legal repository. To learn which client or engagement is active, one reads a single line in the practice-level CLAUDE.md, and running `/litigation-legal:matter-workspace switch <slug>` rewrites that same line. The `matter-workspace` skill calls it "the single source of truth": the `Active matter:` line under `## Matter workspaces`.